**Q: Our corporate proxy uses NTLM. Will Claude Desktop pop up a box for the proxy login when someone runs a web search?**

No. Claude Desktop on 3P (the desktop app running on a third-party provider) can't prompt for a proxy username and password. If your proxy requires sign-in, as NTLM does, plan extra web search testing before rollout.

Two workarounds exist. You may need a local forwarding proxy on each device that signs in to your corporate proxy. The other option is to host a remote MCP search server yourself. Any search provider you add also needs its host reachable through your firewall and proxy.